**My External Storage delete is refused outright, while a coworker's went through instantly. What decides it?**

Mostly the bucket's status. In the Anthropic Python SDK, this Admin API call deletes Anthropic's record of an Enterprise Frontier Safeguards (EFS, in beta) bucket and returns an object with its `id`:

```python
client = anthropic.Anthropic()

deleted = client.beta.organization.external_storage.delete(
    "estrg_01SDCCSbTxrXDpWc1phhtcfK"
)

print(f"id: {deleted.id}")
```

A bucket in `pending_configuration` or `available` has its External Storage deleted at once, which likely explains your coworker's result. Anthropic refuses the delete for an `active` bucket. It also refuses while your organization's policy lists the bucket, until you remove the bucket from the policy. A `draining` bucket follows a separate path, where the first call returns a 400 error with `external_storage_in_use`.